**Is there a history of changes made through the Plugins API?**

*Somebody's script changed which plugin version our Claude Enterprise members get. I can't find an events endpoint among the plugin routes.*

The events are queried through the Compliance API Activity Feed, where writes made through the Plugins API are recorded for your organization. Look for `claude_plugin_served_version_updated`, which is emitted when the served version changes. Writes through the API are attributed to the API key as an `api_actor` carrying its `apikey_` ID, so you can tell which key the script used. Other events include `claude_plugin_created`, `claude_plugin_version_created`, and `claude_plugin_deleted`. A write that changes no field or setting records nothing, and some removals, such as a plugin removed by a Git synchronization, emit no per-plugin event.